**Q: I found a folder called scan-plugins in the claude-plugins-community repo. What is it for?**

scan-plugins is a composite GitHub Action in the anthropics/claude-plugins-community repository, located at `.github/actions/scan-plugins`. It runs a Claude-based policy and safety scan of external plugin marketplace entries that have changed. It is one of three composite actions meant to work as a system. validate-plugins is the gate that checks invariants and runs `claude plugin validate`, bump-plugin-shas is the maintenance loop that finds stale external SHAs and opens one PR, and scan-plugins is their companion policy layer. A workflow calls it pinned to a commit SHA, never `@main`:

```yaml
      - uses: anthropics/claude-plugins-community/.github/actions/scan-plugins@<PINNED-SHA>
        with:
          anthropic-api-key: ${{ secrets.ANTHROPIC_API_KEY }}
```